**Q: Where do a tool's arguments get declared for the Claude API? I expected a plain list of parameter names.**

They go in `input_schema`, a JSON Schema object on the user-defined tool. This one takes a single mandatory string:

```json
"input_schema": {
  "type": "object",
  "properties": {
    "ticker": {
      "type": "string",
      "description": "The stock ticker symbol, e.g. AAPL for Apple Inc."
    }
  },
  "required": ["ticker"]
}
```

A property left out of `required` is optional. Take a `get_weather` tool with two string properties, `location` and `unit`. With `"required": ["location"]`, only the location is mandatory. Giving `unit` the constraint `"enum": ["celsius", "fahrenheit"]` means that, when present, it must be one of those two values.